**Imports in a Claude Code mod test file**

A Claude Code mod's test file, the `.test.ts` file that `claude plugin test` runs, is not limited to importing the `claude-code/testing` kit. It can also import the mod's own files and sibling `.ts` helpers. That makes ordinary unit tests possible: a plain function from the mod, such as one that encodes a game's rules, can be imported and tested on its own, without the kit.